Three teams at a veterinary-scheduling software company share one Claude Platform organization, and each team wonders whether it must write its own network rule for its keys. Their outbound addresses also change whenever infrastructure scripts add a server.

IP allowlisting, a beta feature, uses a single list for the whole organization. An organization admin or owner enters the IP ranges in settings, and those ranges apply to all three teams. When a covered request arrives, Anthropic takes its public IP address, checks it against the list, and denies the request if the address isn't allowed.

Because the comparison uses the public address, list the addresses that traffic leaves your network from, such as `203.0.113.0/24`, and not private ranges such as `10.0.0.0/8`. For the changing servers, the company's own systems can update the list through the Admin API instead of the settings page.